A solo general counsel at a mid-sized logistics company has a stack of supplier agreements on her desk and wonders whether other lawyers have found a practical way to use AI on this kind of paperwork. She would rather see real use than read a feature list.

Anthropic has an on-demand webinar for this question, titled "Claude for Legal teams." It shows how in-house legal teams and law firms are using Claude Cowork across three areas: contract review, drafting and day-to-day document work. Both kinds of legal practice are covered, so an in-house lawyer like her is part of the intended audience, as is an attorney at a firm. The featured speakers are Maggie Russo (Applied AI), Mark Pike (Legal Counsel) and Grace Stewart (GTM), all of Anthropic. She can find the webinar at https://claude.com/resources/webinars/claude-for-legal-teams and watch it on demand.